**Q: For Claude Code on Bedrock, what's the practical difference between running `aws configure` and just exporting my keys?**

The difference is where the key lives. `aws configure` saves an IAM user's access key to a profile in your `~/.aws` directory. Exported environment variables set an access key, or temporary credentials with a session token, in the current shell only. In Bash or Zsh:

```bash
export AWS_ACCESS_KEY_ID=your-access-key-id
export AWS_SECRET_ACCESS_KEY=your-secret-access-key
export AWS_SESSION_TOKEN=your-session-token
```

Omit the `AWS_SESSION_TOKEN` line if the key belongs to an IAM user, since only temporary credentials require it. Whichever you choose, AWS warns against using an IAM user's access keys when you develop purpose-built software or work with real data.